**What the Common Room plugin needs before it works**

Every skill and command in the partner-built Common Room plugin (anthropics/knowledge-work-plugins on GitHub) draws on one primary data source, and the plugin does not function without it. Two conditions apply: the connection must be made, and it must be authenticated. The entry for this data source appears in the plugin's `.mcp.json`. It is the Common Room MCP server, whose address is:

```
mcp.commonroom.io/mcp
```